**Q: Claude Tag reports `injection failed` on our AWS role, and I see nothing new in CloudTrail. That proves it never tried, right?**

Not necessarily. For an AWS role connected through Claude Tag's federated agent access, look for the role's `AssumeRoleWithWebIdentity` event in CloudTrail in the US East (N. Virginia) region or in a multi-region trail, and allow for log delivery delay. Unless the reason says the sign-in was refused, no new event can also mean Claude reused credentials from an earlier sign-in, so investigate it as a request that failed after a successful sign-in. If the event failed, or the reason says the sign-in was refused, treat it as AWS refusing `AssumeRoleWithWebIdentity`, even when you find no event.